A developer running a school timetable service added replay protection to her MCP server: it remembers each token's `jti` claim and rejects a second request carrying the same value. Since then, agents' tool listings and calls fail partway through.

The check conflicts with how agent identity works in self-hosted Claude Managed Agents. The server signs a new short-lived JWT naming the agent for each tool listing or tool call. One listing or call can take several requests, though, and those requests carry the same token. A repeated `jti` is therefore normal traffic, and the receiver should accept it.

She can remove the uniqueness rule and keep the required checks: the signature, `iss`, `aud`, a future `exp`, an `iat` not in the future, header `typ` of `agent+jwt`, `token_use` of `agent`, and an access rule allowing `agent_id`.